An interior design app plans to move from `claude-sonnet-4-6` to `claude-sonnet-5-6` in the same quarter that furniture retailers start covering their own Claude usage. The product lead asks whether the model change could block the payment change, and how settled the payment feature is.

The feature is Linked billing, part of Claude Platform OAuth, which lets a customer pay for an app's Claude usage through its own Claude organization. On the Claude API, it's available through the Messages API with beta status, and the beta covers every model, so both Sonnet versions qualify. Requests that send `billing_policy` need the beta header `user-profiles-billing-2026-10-01`. The lead should weigh the beta status: Claude Platform OAuth is prerelease software whose endpoints, parameters and behavior can change, and it might not be suitable for production use.